**Handing retries to a separate worker on Bedrock**

An airline's crew-briefing app calls claude-opus-5-6 through Amazon Bedrock. The architect plans for the web tier to make first attempts and for a background worker, running under different credentials, to resend refused requests to another model.

The plan touches fallback credit, the Claude Platform beta (`fallback-credit-2026-07-01`) in which a refusal returns `stop_details.fallback_credit_token` for a retry to redeem. Amazon Bedrock has no workspaces, so the token is bound to the caller identity instead. The same holds for bedrock-runtime and for Claude Models on Google Cloud (Google managed).

On these platforms, the token belongs to the identity that sent the refused request. The architect should therefore either run the worker under the web tier's caller identity or keep the retry in the web tier itself.